Linking a new workspace to a customer who owns their bucket takes three pieces of information under Enterprise Frontier Safeguards on Claude Platform: who the customer is, which bucket is theirs, and, optionally, which encryption key. Through the Admin API, the customer's user profile ID goes in `user_profile_id`, the registered bucket goes in both `safeguards_storage` and `transcripts_storage`, and a registered key goes in `external_key_id`. These fields are set on the request that creates the workspace, and the credential behind that request must be able to attach storage.